Minimum cacheable prompt lengths are set per Claude model and hold across four platforms wherever the model is available: the Claude API, Claude Platform on AWS, Claude Models on Google Cloud (Google managed) and Claude in Microsoft Foundry. A minimum is the token count that a prompt must reach before prompt caching stores it. Amazon Bedrock (`bedrock-mantle`), which AWS operates, is not in that group; the Bedrock prompt caching documentation gives its minimums, failure behavior and usage field names.